**Q: What is MT Newswires? I saw the name in the Claude marketplace.**

MT Newswires is a plugin listed in the Claude marketplace, at claude.com/marketplace/plugins/mt-newswires. The company behind it is a financial news provider, and the listing's tagline is its own description of itself: "Trusted real-time global financial news provider". The word "trusted" there is MT Newswires' claim about itself.

What the listing offers is the company's MCP server, which delivers news from the MT Newswires global newsroom. The page carries an "Add to Claude" link and names seven tools, among them `search_news` and `fetch_news_by_security`.